**`suppress_notification` on Deny Spend Limit Increase Request**

`suppress_notification` is an optional boolean in the request body of the Claude API's Deny Spend Limit Increase Request endpoint, and the endpoint accepts no other body parameter. Setting it stops the email that Anthropic would otherwise send to the requester, the person who asked for the higher spend limit.

```bash
curl https://api.anthropic.com/v1/organizations/spend_limit_increase_requests/$SPEND_LIMIT_INCREASE_REQUEST_ID/deny \
    -H 'Content-Type: application/json' \
    -H 'anthropic-version: 2026-10-21' \
    -H "Authorization: Bearer $ANTHROPIC_API_KEY" \
    -d '{"suppress_notification": true}'
```